Research summaries, automated data flows and an inbox check for overlooked items were the personal tasks that Quantium executive Justin Spratt handed to one Anthropic product, saying "It means I drop fewer balls." That product was Claude Cowork, which lets Claude work with local files and complete tasks autonomously. Spratt also reported strong interest from the enterprises Quantium speaks with: "The demand for Cowork is enormous. Every CIO and CISO we talk to is asking about it."